Thirty seconds after correcting a setting in the Claude Console, the developer of a subtitle generator repeats the step that trades a studio's approval for tokens. It is refused again, and she starts writing to ask the studio for another approval.

That message can wait. In Claude Platform OAuth linked billing, which is in beta, an `unauthorized_client` error from the code exchange points to the app's setup, and the refusal doesn't use up the authorization code. The code lasts 5 minutes, so she can fix what's missing and exchange the same code again.

A second refusal doesn't prove that the fix was wrong. A saved change can take a few minutes to reach `auth.claude.com`, so the next step is to wait and retry. If the code expires before an exchange succeeds, the studio does have to be sent to approve again.